# Glossary: data handling terms for the Claude API

**Zero data retention (ZDR).** An arrangement under which customer prompts and responses are not stored at rest once the API response has been returned, except where storage is needed to comply with law or combat misuse. It comes as Legacy ZDR and as Enterprise Frontier Safeguards ZDR (EFS ZDR), which is in beta.

**HIPAA readiness.** An arrangement under which data can be retained, with safeguards that protect PHI (protected health information). It is designed as an alternative to ZDR for organizations that handle PHI, so such an organization does not need ZDR in addition. The set of features it covers differs from the set that ZDR covers.

**BAA.** The business associate agreement executed to enable HIPAA readiness. In an eligible organization, an organization admin reviews and executes Anthropic's standard BAA in the Claude Console, on the Data privacy page at `platform.claude.com/data-controls/privacy`. An organization that requires a negotiated BAA contacts the Anthropic sales team.

**"Yes (qualified)".** A ZDR eligibility rating for features that retain a small, documented set of technical data rather than prompts or Claude's outputs. These features may be used under a Legacy ZDR arrangement. Structured outputs is one example: only the JSON schema is cached, for up to 24 hours since last use.

**Flagged chat or session.** One that Anthropic's automated trust and safety systems have flagged. Its inputs and outputs may be retained for as long as 2 years, and neither ZDR nor HIPAA arrangements remove that possibility. Retention required by law is likewise an exception to both.